**One corrected comma, and what it costs a cached prompt**

Fixing a single comma near the top of a long system prompt seems harmless, but in the Claude API it invalidates all cached content that comes after the comma. How small the change is makes no difference; what counts is how much of the request follows it. For this reason, developers freeze the system prompt, keep tools in a deterministic order, and think about where content that changes between calls is placed. The behavior comes from how prompt caching works: it is a prefix match, compared byte for byte.